Patrons of a public library chat with a reading-recommendation bot for weeks. Its developer wants old conversations boiled down while the last two exchanges stay untouched. Claude Platform offers keep-tail compaction for this: the app summarizes the older turns and resends the recent ones verbatim after the summary block. The feature is in beta on the Messages API, runs only on select models such as Claude Opus 5.6, and requires the beta `compact-2026-09-04`. With the Python SDK on the Claude API, `older` holds the messages before the cut and `recent` holds the rest:

```python
summary = client.beta.messages.create(
    model="claude-opus-5-6",
    max_tokens=16000,
    betas=["compact-2026-09-04"],
    messages=older,
    compaction={"type": "summarize"},
)
if summary.stop_reason == "compaction":
    history = [{"role": "assistant", "content": summary.content}, *recent]
```

The request that continues from the new `history` carries the same beta. No parameter selects the kept turns; the app chooses the cut itself.